Ten minutes before a call, an advisor realizes he needs to refresh his memory on a couple's household and their financial plan. Assembling that picture by hand would take longer than he has.

A partner quoted on Anthropic's Claude for Financial Advisors page addressed this gap. The partner said: "Bringing Claude together with Tamarac and MoneyGuide means an advisor can understand certain elements of a household or a financial plan in the time it takes to ask."

The statement is limited to "certain elements," so it does not promise a view of everything about a household or plan. The method it describes is asking a question, with Claude brought together with those two products. The partner's reasoning was that every hour an advisor spends assembling information is an hour not spent with a client.